A small team ships a command-line tool written in Java that sends log excerpts to Claude for summaries. Its lead, Adaeze, wants to hand users a single executable compiled ahead of time, with no separate Java runtime to install, and she needs to know whether the client library she depends on supports that kind of build.

What she is describing is a GraalVM native image, a Java application compiled into a standalone binary. The Anthropic Java SDK added GraalVM native image support to its client in version 3.1.0, released on 2026-10-21, so that is the version to move to. If her tool is still on a 2.x release, the upgrade crosses 3.0.0, which carried a breaking change for API version 2026-10-21.

Version 3.1.0 also changed the API side: user profiles gained enforcement status, actions and a filter.